One AWS account at a wedding-planning site hosts a speech-drafting Lambda function, an image resizer, and a billing job, each with its own IAM role. Only the speech drafter uses Claude, but a wildcard looks easier to maintain than a full role name.

In Workload Identity Federation, a federation rule for AWS should be as specific as the workload allows. That means putting the exact role ARN in `subject_prefix`, which is matched against the `sub` claim of the STS token:

```json
"subject_prefix": "arn:aws:iam::123456789012:role/speech-drafter"
```

A broader value such as `arn:aws:iam::123456789012:role/*` is appropriate only when multiple IAM roles should map to the same Anthropic service account. The resizer and the billing job have no reason to act as that service account, so the exact ARN is the right choice here.